**Reply to a colleague whose cluster policy rejected the Secret patches**

You wrote that you reinstalled the sandbox chart for self-hosted Claude Managed Agents on GKE, as part of the Agent Sandbox move from `v1alpha1` to `v1beta1`, and that an admission policy refused the Secret edits when you updated owner references (step 6). That step exists so that deleted sandboxes don't leave volumes and Secrets behind. Run the loop with `secrets,` taken out:

```bash
for object in $(kubectl -n cma get pvc,pods,services -o jsonpath='{range .items[?(@.metadata.ownerReferences[0].apiVersion=="agents.x-k8s.io/v1alpha1")]}{.kind}/{.metadata.name} {end}'); do
  kubectl -n cma patch "$object" --type=json -p '[{"op":"replace","path":"/metadata/ownerReferences/0/apiVersion","value":"agents.x-k8s.io/v1beta1"}]'
done
```

This leaves you a standing chore. Each time a sandbox that predates the move is deleted, remove the Secrets whose names start with `<sandbox-name>-nonce`. Skip it and that session can't get a new sandbox.

Next, look for stranded storage. A sandbox deleted before the owner references were updated leaves its volume. Put `kubectl -n cma get pvc` next to `kubectl -n cma get sandboxes`, and delete a `workspace-<sandbox-name>` volume only when its sandbox is missing from the second list. The files can't be recovered afterward.

You also said that the Managed Agents upgrade is half done. Complete the upgrade guide's "Start the new release" part before testing, and run its `helm upgrade` for each sandbox chart that you didn't switch or reinstall.

Then test with two sessions, one new and one older, and have each run a command. Failures are explained in `kubectl -n cma logs deployment/cma-dispatcher`. Your maintenance exclusion can come off once both sessions work and neither version check shows `v1alpha1`.